**How do I identify the outgoing CA before replacing it? Claude Enterprise MCP tunnel, and we supplied the server cert.**

Record its SHA-256 fingerprint. The file to use is the `ca.crt` of the certificate authority (CA) that signed the `tls.crt` currently deployed, so the fingerprint describes the issuer. Change to the directory that holds that `ca.crt` and run this shell command:

```bash
openssl x509 -in ca.crt -noout -fingerprint -sha256 | cut -d= -f2 | tr -d : | tr A-F a-f
```

The pipeline keeps the value after the equals sign, strips the colons and lowercases the hex letters. Save the result in your records. At the end of the replacement, an Owner revokes the CA with this fingerprint under **Certificates** on the tunnel's page.